A Claude Code session that no longer continues by itself after a claude.ai usage limit resets may have the relevant key in the wrong file. An entry in `.claude/settings.json` or `.claude/settings.local.json` switches automatic continue off whenever user settings, managed settings, and the `--settings` flag all leave the key unset. The key is `autoContinueAtUsageLimit`, which requires Claude Code v2.1.234 or later. Its value is taken only from user settings, `--settings`, or managed settings, so put it in one of those.